**Q: Cleaning up config. Every custom tool we send to the Claude API has `"allowed_callers": ["direct"]`. Safe to delete that line?**

Yes. `allowed_callers` is the optional array on a tool definition that restricts who may invoke the tool, and `"direct"` is what the Claude API assumes when the property is missing. With or without the line, the model can call the tool itself by emitting a `tool_use` block.

Keep the property only on tools where you want something other than that default, such as letting code in a code execution sandbox make the call. A few tools have tighter rules: `mcp_toolset` doesn't support `allowed_callers`, the wait tool returns a 400 error for it, and `computer_toolset_20260801` and `browser_toolset_20260801` accept only `["direct"]`.